**Questions and answers about what AI Fluency for Scientists teaches**

*What will I be able to do after this Claude Academy beta course?*
It names three outcomes: getting help with the analysis of sensitive data without sharing the data, asking for checkable answers that show their code, assumptions and sources, and handing off an entire workflow while testing whether the result deserves trust.

*How is it organized?*
There are six parts. "Lay the groundwork" comes first, followed by "Give AI the context and goals it needs" and "Build good habits for working with AI." The second half is "Learn to work agentically," "Find the edge of Claude's evolving capabilities" and "Set benchmarks for the progress that matters to you."

*Where do I decide what to share with an AI?*
That happens in "Lay the groundwork." Before giving an AI your work, you plan how you will collaborate with it and which data you feel comfortable sharing, and you end with rules for what you want to share.

*Why go beyond chat?*
A chat has you directing every step, which means that the AI saves time only while you are present. "Learn to work agentically" covers handing over a whole workflow and judging whether to trust the output. You come away with a tested skill and an agent that reports on your field weekly.

*Can I rely on public scores to judge a new model?*
They say little about your own work. The last part has you build a repeatable benchmark that shows in minutes whether a new model is better at your tasks, and has you decide beforehand what you will do when it is.